# Review notes: retention claims in a Claude API integration plan

The comments below correct statements from a plan that assumes zero data retention (ZDR), the arrangement that prevents prompts and responses from being stored at rest after the Claude API responds, except to comply with law or combat misuse.

**Claim: "Message threads never touch disk, so they are ZDR eligible."**
The first half is right. A thread, used through `thread` on `/v1/messages`, holds the conversation, system prompt and tools in memory under a server-managed encryption key, writes nothing to durable storage, and is deleted at most 1 hour after last use. It is nonetheless ineligible for ZDR and for HIPAA readiness. Under Legacy ZDR and EFS ZDR (beta), some such requests are rejected with a `400` `thread_unsupported_request` error; resend the whole conversation without `thread`. Other ZDR-eligible features are unaffected by thread use.

**Claim: "Claude Managed Agents is never covered by ZDR."**
Self-hosted Managed Agents is eligible under Legacy ZDR. Outside that case the statement holds: sessions are stateful and their transcripts remain until deleted by you. No Managed Agents sub-feature is HIPAA eligible. The plan should also note that EFS ZDR, or turning Anthropic Human Review off, limits Anthropic's service to running sessions in some workspaces only.

**Claim: "'Yes (qualified)' features store our prompts, so avoid them."**
They store neither prompts nor Claude's outputs. What they retain is a small, documented set of technical data, and a Legacy ZDR organization can use them.

**Claim: "HIPAA readiness is ZDR with an extra agreement."**
The two differ. HIPAA readiness permits retention with safeguards for protected health information (PHI) and covers its own set of features. For organizations handling PHI it serves as an alternative to ZDR, so ZDR is not needed on top of it.